**A short video on call preparation and scheduled tasks**

Anyone who wants to watch Claude Cowork get a user ready for a major call, or see how recurring tasks are set up to run automatically on a schedule, can find both demonstrations in one video. It runs 4 minutes and is published on Claude Academy under the title "Delegating and scheduling tasks in Claude Cowork." Claude Cowork is the product for delegating complete, multi-step work to Claude.